**Canvas connector in Claude for Education organization settings**

The Canvas connector is where the Claude LTI, the integration between Canvas and Claude for Education, is turned on from the Claude side. Sign in to Claude for Education as an administrator and navigate to **Organization settings > Connectors** at https://claude.ai/admin-settings/connectors. Find **Canvas** and click "Enable." A settings modal then pops up for the required information.